**Is there a log of who's uploading, downloading or removing files through Claude's Files API? What event names should I search for?**

Yes, if your organization's Compliance API is turned on. Its Activity Feed then records three Files API operations when they come from the Claude Console, a CLI sign-in or a Developer API key:

| Operation | Request | Activity type |
| --- | --- | --- |
| Upload | `POST /v1/files` | `platform_file_uploaded` |
| Content download | `GET /v1/files/{file_id}/content` | `platform_file_content_downloaded` |
| Deletion | `DELETE /v1/files/{file_id}` | `platform_file_deleted` |

Search on the values in the last column. To trace a removed file, for instance, look for `platform_file_deleted`. Only operations made while the Compliance API is on get recorded.